A bakery owner keeps her books in one program, pays staff through another, takes card payments at the counter and sells cakes online. Before trying Anthropic's small-business plugin, she asks which money and sales tools it groups together as equals.

The plugin's `shared/connector-neutrality.md` file lists connectors (links to outside tools) by category, and those in one category are peers. For finance and commerce the lists are:

- Accounting ledger: MYOB, NetSuite, QuickBooks, Xero, Zoho Books
- Payroll: Gusto, QuickBooks Payroll
- Payments: PayPal, Square, Stripe
- Storefront and point of sale, which holds orders and stock: Shopify, Square

Square appears in two categories, payments and storefront. The position of a name in a list is not a ranking, because every list in the plugin that names more than one connector uses alphabetical order.